**Q: Our team is picky about style and reviews. How do I get Claude Code's GitLab merge requests to follow our house rules?**

Create a file named `CLAUDE.md` at the root of the repository. It is the place to define your coding standards, review criteria and project-specific rules. When Claude Code runs in a GitLab CI/CD job, it reads `CLAUDE.md` during the run and follows those conventions when it proposes changes.

Instructions that apply to only one task can go in the prompt passed with `-p`, for example `claude -p "Review this MR"`. Keep `CLAUDE.md` focused and concise, which helps performance. Claude Code for GitLab CI/CD is in beta and is maintained by GitLab.